A fitness coaching app keeps a record for each end user on Claude Platform. The developer is tempted to drop home addresses and private notes into the record's free-form field, reasoning that the company's own encryption key protects everything in the workspace.

That reasoning fails for user profiles. Profile fields such as `name` and `metadata` are encrypted with Anthropic's key, and customer-managed encryption keys (CMEK) on Claude Platform don't cover them. User profiles remain available when CMEK is set up, so the app can keep using them. The rule is to keep sensitive personal data out of profile `metadata`. The developer should leave the addresses and private notes out of that field and count both `name` and `metadata` as data held under Anthropic's key.